# The structure of "AI Fluency for Scientists (beta)"

"AI Fluency for Scientists (beta)" is a Claude Academy course for working life scientists, whether their work is at the bench, computational or clinical. It assumes no previous experience with AI and is divided into six sections.

The first, *Lay the groundwork*, asks for planning before any work is handed over. Learners develop a plan for how they will collaborate with an AI and decide what data they feel comfortable sharing with it, ending with rules for what they want to share.

The second, *Give AI the context and goals it needs*, starts from the observation that AIs tend to give generic answers unless they have context about your work. The remedy is a system through which the AI can reach the information it needs, so that each conversation does not begin from scratch. Standing instructions, which are instructions saved in Claude's Settings, are one way to build it.

*Build good habits for working with AI* comes third and covers seven habits that apply to any AI tool. *Learn to work agentically* follows and shows how to hand over a whole workflow. The fifth section is *Find the edge of Claude's evolving capabilities*, and the last is *Set benchmarks for the progress that matters to you*.

One skill appears as early as the second section, in the lesson "Give Claude persistent context". The course calls it "feeling around" the edge of Claude's capabilities: a learner tries something, sees where it stops working, and asks Claude why. The skill is worth building because capabilities change all the time.